Report-pack is a skill in Anthropic's Small Business plugin that chains two other skills, `report-builder` and `business-pulse`, to deliver an owner's recurring numbers. Its instructions tell Claude not to rebuild the report logic inside report-pack itself. The stated reason is ownership: `report-builder` owns the spec (the description of what the pack contains), the math and the workbook, so report-pack invokes that skill for those parts.